Toolset entries for computer use or browser use are incompatible with the `fine-grained-tool-streaming-2025-05-14` beta header: the Claude API rejects any request that includes both. Fine-grained tool streaming, which delivers tool input as it is generated without buffering or validation, is still available in such a request. Remove the header, then set `eager_input_streaming` on each user-defined tool that needs the unbuffered delivery.